**Design note: an Enterprise Admin API key for a Claude Enterprise cost dashboard**

*Goal.* Show usage and cost next to project tags and member spend limits, with an optional admin mode that makes changes.

*Reports.* The dashboard's figures come through the `read:analytics` scope. A scope is a permission held by an Enterprise Admin API key, and this one opens two APIs. The Claude Enterprise Analytics API supplies engagement, adoption, cost and usage reports. The Usage and Cost Analytics API supplies token usage and cost reports.

*Project tags.* The Admin API for project tags is in beta. With `read:project_tags`, the dashboard can load the organization's tags, the list of values for each tag, and the tags set on each project. Admin mode would add `write:project_tags` to add values to a tag's list and to set or remove tags on a project. Both scopes act on projects across the whole organization, so private projects are included.

*Spend limits.* The Spend Limits API scope `read:spend_limits` returns the limit that applies to each member and members' requests for an increase. Admin mode needs `write:spend_limits` to approve or deny those requests and to set or clear per-user limits.

*Scope sets.*

| Mode | Scopes |
|---|---|
| View only | `read:analytics`, `read:project_tags`, `read:spend_limits` |
| Admin | The three above, plus `write:project_tags` and `write:spend_limits` |

*Who selects them.* The primary owner has to select the scopes in either mode, being the role that can select any scope. An organization owner can select only Compliance API scopes, on a key for their own organization, and none of the dashboard's five scopes is in that family. An organization owner who wants this key must ask the primary owner.